**Code review: client setup for a Claude API service in Python**

A pull request adds proxy support to a service built on the Anthropic Python SDK. It contains this code:

```python
import httpx2
from anthropic import Anthropic

client = Anthropic(
    base_url="http://my.test.server.example.com:8083",
    http_client=httpx2.Client(),
)
```

**Comment 1: replace the raw HTTP client.** A bare `httpx2.Client` is not what the SDK expects you to hand it. Use `DefaultHttpxClient` so the timeouts and connection limits that the SDK sets by default stay in place. If this service later moves to async code, `DefaultAsyncHttpxClient` plays the same role. Switching to a client from the `httpx` package is not a fix; that must never be passed.

**Comment 2: the proxy is missing.** It belongs on the HTTP client, as the `proxy` argument:

```python
from anthropic import Anthropic, DefaultHttpxClient

client = Anthropic(
    base_url="http://my.test.server.example.com:8083",
    http_client=DefaultHttpxClient(proxy="http://my.test.proxy.example.com"),
)
```

**Comment 3: the test address does not have to live in code.** The `base_url` argument is valid, but the SDK also accepts the base URL from the environment variable `ANTHROPIC_BASE_URL`. With that variable set, the argument can be dropped.

**Comment 4: use the built-in logging.** The author asked how to get diagnostic output while trying the proxy. Setting `ANTHROPIC_LOG=debug` turns SDK logging on, and `ANTHROPIC_LOG=info` is the other option. Either way, the records go through Python's standard `logging` module.